**Q: Is there anything in Anthropic's plugin repos that would help Claude add in-session chat to a Zoom web app?**

Yes. Anthropic's knowledge-work-plugins repository on GitHub contains a partner-built Zoom plugin for Claude, in `partner-built/zoom-plugin`. Its purpose is planning, building and debugging Zoom integrations: picking the right Zoom surface, shaping an implementation, debugging failures, and pointing to the relevant Zoom references. Its video-sdk skill includes a chat example guide at `skills/video-sdk/web/examples/chat.md`, which explains how to implement chat in the Zoom Video SDK for Web. That guide covers getting the chat client, sending and receiving messages, chat history, chat privileges and file transfer, and it includes a complete example `ChatManager` class in JavaScript.